# Code review: an administration script using the Anthropic Ruby SDK

The pull request upgrades an organization administration script to version 2.7.0 of the Anthropic Ruby SDK. One changed function prints RBAC (role-based access control) roles:

```ruby
def role_label(role)
  role.name
end
```

**Comment 1, please change.** RBAC roles received `display_name` in 1.77.0 (2026-10-07), and `name` was deprecated in that release. Return `role.display_name`.

**Comment 2, suggestion.** Version 2.4.0 (2026-11-02) added generally available methods for analytics, spend limits and RBAC, so the script can call those. The release also put `user_profile_id` on External Keys and Workspaces, which could go into the export.

**Comment 3, simplification.** The script lists all workspaces and then selects a few in Ruby. List workspaces has had an `ids` filter since 2.5.0 (2026-11-04), and an `include_default` parameter since 1.77.0.

**Comment 4, user profiles.** User Profiles became generally available in 1.81.0 (2026-10-20). Enforcement status, actions and a filter came in 2.1.0 (2026-10-21). If polling is unwanted, consider webhooks: 1.82.0 (2026-10-20) added organization webhook endpoints and user profile enforcement events, and 2.7.0 (2026-11-09) added the `user_profile.program_status_updated` event.

**Comment 5, follow-up work.** Three items on the team's list are already covered at this version. Telemetry destinations in the Admin API, with an endpoint for testing a destination, date from 1.79.0 (2026-10-14). Workspace rate-limit updates joined the Admin API in 1.81.0. Signing organization members out everywhere was added in 2.6.0 (2026-11-05).

**Verdict.** Approve once `role_label` reads `display_name`.